The token cost of `xhigh` effort with adaptive thinking on Claude Sonnet 5.5 depends on how a reasoning task's JSON is requested. Under structured outputs, where the response text is schema-matching JSON, `xhigh` consumes more output tokens than `high`. When JSON is only asked for in the prompt, total output tokens stay about level with `high`. The working relocates from the response text into thinking, and the reply nearly always contains the JSON by itself.